# How to recover when `/rewind` doesn't restore your code in Claude Code

The `/rewind` command in Claude Code lets you pick an earlier point, called a checkpoint, and restore code from file backups. When a restore doesn't complete, the message tells you what state your files are in.

1. **Check whether anything changed at all.** The message `The file backups are still being copied. Nothing was changed. Try again in a moment.` can appear when you restore code soon after `/branch`, while Claude Code is still copying the backups to the new session. Your files are untouched. Open `/rewind` again and select the same point.

2. **Deal with files that failed.** `Couldn't restore N files: the backup is missing or the file can't be written` calls for two manual steps, in order. First make the failed files writable, and then restore them from version control.

3. **Clean up newer files.** After a failed restore you may see `Kept N files created since then, because a restore failed`. Files that Claude created after the checkpoint are still on disk. Delete them yourself if you don't want them.

4. **Protect the conversation too.** If `/branch`, `/fork` or a similar command tells you that the conversation `isn't being saved`, run `/export` to keep a copy of it.

These messages and recovery commands apply in the CLI, the Desktop app and cloud sessions, since all three wrap the same Claude Code CLI.